Ferry crews have filed two complaints about the timetable-planning agent that the operator runs on its own servers. One says "it never answers," and the other says "it dies on the seasonal schedules." The developer needs to know which is true, because the fixes differ.

In self-hosted Claude Managed Agents, trouble at the model gateway, the service that relays the server's model calls, shows up in two patterns. A short test message followed by a long request tells them apart.

* **All turns fail, short or long:** Verify the gateway's address and credential. Then see whether it refuses part of the request or refuses streamed calls.
* **Short turns work and long replies fail:** If replies stream, suspect buffering in the gateway. If they don't stream, suspect read timeouts on the gateway or its proxies that are shorter than `limits.model_call_timeout` (20 minutes by default).